**My cleanup tool returns an empty string on success. What goes back to the session?**

*And when it raises, is there a separate error event? Claude Managed Agents (beta), Python.*

Both cases use `user.custom_tool_result`. Anthropic's reference custom tool loop (Python 3.11+, `anthropic` 2.19.0+) substitutes the text `(no output)` for an empty result. For a failure it puts the error text in `content` and sets `is_error` to True:

```python
is_error = False
try:
    text = await call_tool(call.name, call.input)
except Exception as error:
    text, is_error = f"Tool failed: {error}", True
await send(
    {
        "type": "user.custom_tool_result",
        "custom_tool_use_id": call.id,
        "content": [{"type": "text", "text": text or "(no output)"}],
        "is_error": is_error,
    }
)
```

`call_tool` is your async tool dispatcher, and `send` posts the event through `sessions.events.send`. Because the `except` clause catches any `Exception` from the tool, a failing tool gets reported to the session and the loop continues.